Customer-inquiry-intake, the skill in the Claude for Manufacturing plugin that processes customer requests for quotation, surfaces an inquiry as stale when the customer has not replied. Being stale never cancels, declines or closes it. The skill also has a fixed stopping point: its work ends with the registers of missing and ambiguous items, the questions for the customer and the bid/no-bid recommendation. Machine hours, cycle times and costing are left to another skill, quote-build.